Folders named `data` are scattered all over the server of a neighborhood bakery's ordering site: one for product photos, one for the database, and one belonging to Claude's retired link to the orders. A careless relative-path delete from the wrong place could wipe the wrong folder.

For a Docker Compose install of an MCP tunnel in Claude Enterprise, deleting the stored credentials means deleting that install's `data/` directory. Write out the full path so that identically named directories elsewhere are left alone:

```bash
sudo rm -r /path/to/mcp-tunnel/data
```

Replace the path with the install's real location. This is the last removal step, done after the tunnel is archived, and it applies to every install so that a new one doesn't reuse the certificate authority (CA). Once no install uses the CA, delete backups of these credentials too.